**Zencoder already had years of agent work behind it. Did adopting the Claude Code SDK mean throwing out its own agent technology?**

It did not. Zencoder had been building AI agents for years, and Anthropic's case study says the Claude Code SDK complemented its existing capabilities rather than replacing them. Founder Andrew Filev said the SDK let the company rapidly add Claude Code alongside its own agent core. In his words: "We could focus on what we do best, building exceptional developer experiences and tool integrations, while leveraging Claude's inference power for the agentic core."